**Higher cost after moving old prompts to a newer Claude model**

A team that migrates to a newer Claude model and reuses its prompts unchanged may pay more per task without better results. In a support-desk evaluation run by Anthropic, such carried-over prompts raised the cost per ticket noticeably while accuracy stayed the same. Text tuned for the earlier model causes the later one to do more work than the task calls for. The fix is a prompt audit of the dated wording, which lowered cost in that evaluation and improved accuracy in one migration. Small, recently audited prompt surfaces don't need it.